Getting a local copy of something that a skill or the code execution tool produced takes two steps with the Claude Files API in Python. Fetch the content by ID with `client.files.download`, and pass a path such as `"output.txt"` to the result's `write_to_file` method. User-uploaded files are excluded from downloading. The minimum SDK is 0.124.0, no beta header is used, and Amazon Bedrock and Google Vertex AI don't offer this API.

```python
import anthropic

client = anthropic.Anthropic()

def save(file_id):
    file_content = client.files.download(file_id)
    file_content.write_to_file("output.txt")
```